# Review: a lab's note for moving the Claude Science results folder

A lab member drafted a note for a Linux server connected to Claude Science with remote control. The server was first set up by copying the command from **Add compute** under **Remote compute** at claude.ai/science, running it in a terminal there, signing in with the same Claude account and organization, and answering yes to the questions. Pressing Enter at the results question had chosen `~/claude-science-work`. The draft moves results with this command:

```bash
~/.local/bin/claude update && ~/.local/bin/claude remote-control --only-plugins claude-science --config claude-science.work_folder=/data/liver-rnaseq/results
```

**Comment 1: the path.** The command's shape is right, but `/data/liver-rnaseq` is the lab's data folder. The results folder must be new or empty and must sit outside the data folders. The general form is:

```bash
~/.local/bin/claude update && ~/.local/bin/claude remote-control --only-plugins claude-science --config claude-science.work_folder=/path/to/folder
```

**Comment 2: a missing step.** If the machine is connected in an open terminal, press Ctrl+C there before running the command.

**Comment 3: a missing condition.** Changing the folder works only with the sandbox on. The sandbox is what limits the files and sites that code can reach.

**Comment 4: "everything Claude produces will be in the new folder."** Reports and exports stay in `~/claude-science`, and on Linux so do copies of finished files.

**Comment 5: "project uploads can't be used on the server."** This line should go. In a chat inside a project, Claude can copy files uploaded to that project to a Linux machine connected with remote control, and code there can then use them.